**So, embarrassing story: I made a Claude API key yesterday, closed the tab, and never pasted it anywhere. I assumed I could go back and reveal it later. How do I see it again?**

You can't view it again. The Claude Console shows the full value of a new Developer API key, the secret your code uses to call Claude, only once, when you create it. The fix for a lost key is to create a new one: open `platform.claude.com/keys/api-keys` and click **Create key**. This time, copy the value while it is on screen and store it somewhere safe, such as a secrets manager, before you leave the page.